**`ANTHROPIC_GOOGLE_CLOUD_WORKSPACE_ID`**

The environment variable `ANTHROPIC_GOOGLE_CLOUD_WORKSPACE_ID` supplies the workspace for `Anthropic\GoogleCloud\Client`. In the Anthropic PHP SDK, that beta client connects to Claude Models on Google Cloud (Anthropic managed), and it requires `google/auth` as a soft dependency. Developers who prefer to pass the value in code can use the constructor's `workspaceId` argument, shown here with a variable that holds the workspace ID:

```php
$client = new Anthropic\GoogleCloud\Client(workspaceId: $workspaceId);
```